Before any partial text arrives on a Claude Managed Agents connection with live previews enabled, the client learns which event is coming. The pieces of an `agent.message` then follow, looking like this:

```json
{"type": "event_delta", "event_id": "sevt_01abc...", "delta": {"type": "content_delta", "index": 0, "content": {"type": "text", "text": "Here is the summary"}}}
```

Those `event_delta` events are preceded by a notice emitted at the moment the previewed event begins:

```json
{"type": "event_start", "event": {"type": "agent.message", "id": "sevt_01abc..."}}
```

This notice, containing the upcoming event's `type` and `id`, is `event_start`.